**Who is the Rate Limits API meant for, and does it cover workspaces or only the whole organization?**

It was released for administrators, and it covered both levels. Anthropic shipped the Rate Limits API on April 24, 2026, as a way for administrators to programmatically query the rate limits configured for their organization and for its workspaces.

In practice, an administrator on the Claude Platform could have code fetch the configured limits, for example to list a staging workspace's limits next to a production workspace's. The capability announced was querying those configured values.